**Self-test: reading Refresh results for a linked cloud account**

These exercises concern Anthropic's Verification Portal, where admins link AWS accounts, Google Cloud projects, and Azure subscriptions, and where **Refresh** can be clicked on an account that is already linked.

**1. True or false: a refresh is certain to link a Claude Platform organization.**
False. **Refresh** sometimes finishes without linking one. In that case it shows a message, and the next step follows from which message appears.

**2. Mei created a Claude Platform organization moments ago. She clicks Refresh and sees “No Claude Platform organization was found for this account”. What should she do?**
She should hold off for a few minutes and then click **Refresh** again on that linked account, since her organization is new.

**3. Dele clicks Refresh and sees “The Claude Platform organization on this account is already managed under another Verification Portal profile”. Name his options.**
He has two. One is signing in as an admin of the organization that the message refers to. The other is asking Anthropic support, reachable at https://support.claude.com/en/articles/9015913-how-to-get-support.

**4. Dele plans to copy Mei and simply try again later. Is that the remedy for his message?**
No. Mei's and Dele's messages are the two that **Refresh** gives when no Claude Platform organization gets linked, and repeating the refresh after a pause is the remedy for Mei's only. Even for her message, the advice depends on the organization having been created recently.